Definition paragraphs, numbered lists and tables are the three formats suggested for a writer who wants marketing content structured for featured snippets in search. The exact wording of the advice is "Structure content for featured snippets: definition paragraphs, numbered lists, tables". It appears among the SEO fundamentals of the content-creation skill, which is part of the marketing plugin in Anthropic's knowledge-work-plugins repository.